One setting is renamed, one is kept, and one turns into a different method when request code leaves Text Completions for Messages in the `anthropic` Python SDK 1.x. The renamed setting is the token cap, formerly `max_tokens_to_sample=` and now `max_tokens=`. The one left as written is `stop_sequences=`. The third is streaming: where 0.x code passed `stream=True` to `client.completions.create()`, the ported version calls `client.messages.stream(...)` and reads its `text_stream`.